**Q: My script matches repositories by the names in `repos_added` on agent proxy profile updates. Some names are stale and one is just a number. Is the data broken?**

The data is behaving as designed, and the fix is to match on IDs. In the Compliance API's `ccr_agent_proxy_profile_updated` activity for Claude Code agent proxy profiles, the names in `repos_added` and `repos_removed` are display-only labels resolved when the event was recorded. They may lag a repository rename, and a repository whose name is unavailable is listed as its numeric GitHub repository ID instead. The authoritative identity is in `repo_ids_added` and `repo_ids_removed`, and access is enforced against IDs rather than names. Those arrays follow the same order as the name lists and share the 100-entry cap.